**Q: What tools does Adspirer Social Ads expose?**

Adspirer Social Ads, the Meta and TikTok advertising agent in the Claude marketplace, lists ten tools:

- `activate_ad_accounts`
- `competitor_ads_research`
- `get_connections_status`
- `get_meta_campaign_performance`
- `get_tool_schema`
- `get_usage_status`
- `meta_ads_read`
- `meta_ads_write`
- `tiktok_ads_read`
- `tiktok_ads_write`

Each of the two ad platforms has a read tool and a write tool by name: `meta_ads_read` and `meta_ads_write` for Meta Ads, which covers Facebook and Instagram, and `tiktok_ads_read` and `tiktok_ads_write` for TikTok Ads. The listing describes the agent as having full campaign read and write access.